After a reorganization at a travel booking company, Rafael is told that his team's agents and skills now belong in a different department's workspace. He hopes to edit one ID in Terraform and have everything follow.

The Anthropic Terraform provider doesn't support that. Agents, skills, tunnels, and the other resources inside a workspace can't move to another workspace. More broadly, a resource can't move to another platform, organization, cloud account, project, or region.

Rafael has two routes. He can recreate each resource in the new location. Or, where the other department already has an equivalent resource, he can remove his from state with `terraform state rm` and import the one that already exists there. The same two options apply to a team switching regions or changing from one cloud platform to another.